Hannah builds dashboards for a logistics company. The code execution tool produced a chart during her work with the Claude API, and she wants the chart itself. Her script keeps returning information about the file and never the picture.

She is calling the metadata endpoint. The Claude Files API has two GET requests for a single file, and they differ only by a suffix:

```
GET /v1/files/{file_id}           # Get File Metadata
GET /v1/files/{file_id}/content   # Download File
```

The shorter path retrieves metadata, meaning data that describes the file. Adding `/content` downloads the file's actual content. Hannah appends `/content` after her `file_id`. The download is allowed in her case because only files generated by a tool, such as the code execution tool, can be downloaded, and her chart is one of them.